**Q: What does the actual Claude API call look like when summarizing chunks for a RAG index in Python? One request for everything, or one per chunk?**

One request per chunk. In the Claude Cookbook retrieval augmented generation (RAG) guide (July 2, 2024), the function `generate_summaries(input_file, output_file)` loops over the loaded chunks, builds a prompt for each, and sends it with the `anthropic` Python SDK:

```python
response = client.messages.create(
    model="claude-haiku-5-5",
    max_tokens=1024,
    messages=[{"role": "user", "content": prompt}],
)
summary = get_text(response).strip()
```

Here `client` is the Anthropic client, `prompt` holds the summarization instructions and the chunk, and `get_text` is the notebook's helper for getting the reply text. The prompt goes in as a single user message, `max_tokens` is 1024, and `.strip()` trims surrounding whitespace before the summary is stored.